"We've never seen an error, so we must be fine," says the developer of a gym workout coach on Claude Opus 5.5. The app rebuilds its system prompt whenever a member moves from strength mode to recovery mode, then resends the chat with Claude's thinking blocks.

A clean error log proves little here. Editing `system` makes the earlier thinking fail the prefix check, which compares what precedes each thinking block with what preceded it originally. On Claude Fable 5.1, Claude Opus 5.5, Claude Sonnet 5.5, and Claude Haiku 5.5, a failing request with `prefix_mismatch_behavior` unset has two possible outcomes. One is a 400 error. In the other, no error appears: the failing blocks reach the model as ordinary input, they are billed, and Claude works from reasoning about content that has since changed.

The coach should keep `system` fixed and state the new mode in a message at the end.